**Q: How do I point an MCP server at only certain folders?**

Use roots. In the Model Context Protocol (MCP), roots are the feature that grants a server access to specific directories. They bring two benefits: security boundaries around file access, and user-friendly file discovery. If your server should work with one project folder, for example, you would grant it that directory as a root. Roots count among the core MCP features for handling file access safely, and Claude Academy teaches them alongside sampling and notifications in its course "Model Context Protocol: Advanced topics," which includes an interactive walkthrough of each protocol flow.